The `system` parameter of `client.beta.agents.create` sets the system prompt of a Claude Managed Agents agent in the Python SDK. It sits beside `name`, `model` and `tools` on the agent object. The `tools` list in that call can mix the built-in `agent_toolset_20260401` entry with tools you define yourself.

```python
agent = client.beta.agents.create(
    name="Code Reviewer",
    model="claude-opus-5-6",
    system="You are a senior code reviewer.",
    tools=[
        {
            "type": "agent_toolset_20260401",
            "default_config": {"permission_policy": {"type": "auto"}},
            "configs": [
                {"name": "web_fetch", "enabled": False},
                {"name": "web_search", "enabled": False},
            ],
        },
        {
            "type": "custom",
            "name": "run_tests",
            "description": "Run the test suite",
            "input_schema": {
                "type": "object",
                "properties": {
                    "test_path": {"type": "string", "description": "Path to test file"}
                },
                "required": ["test_path"],
            },
            "permission_policy": {"type": "auto"},
        },
    ],
)
```